**What do I send to reauthenticate a Claude Managed Agents session on Claude Platform on AWS? Is there a special event for it?**

No special event is needed. Any user-role event sent to the session reauthenticates it.

The requirement comes from a time limit on autonomous work. On Claude Platform on AWS, a Claude Managed Agents session may run without any user events for up to 6 hours. Past that point, it requires reauthentication before it continues. This is one of the ways sessions on this platform differ from first-party Claude Managed Agents, so an agent that you moved over may meet the limit for the first time. For a job that runs unattended for longer than 6 hours, plan for your application to send a user-role event so that the session can carry on.